**Q: New to this. My CSV has under 2,000 rows, so can I paste it into the prompt and ask Claude Sonnet 5 for aggregate figures?**

That approach did badly in Anthropic's test. The evaluation asked 25 aggregate questions about a 1,862-row CSV, graded by exact match. With the data placed in context, Claude Sonnet 5 got 6, 7, and 7 questions right across three runs, a mean of 26.7%. The runs had thinking disabled, because the in-context approach could not complete at the default, and used a 4,000-token output cap with no prompt caching. The other approach in the comparison uploads the CSV through the Files API and uses the `code_execution_20260120` code execution tool. Test that route on your own data.